**From workbook tab to Word table: a reference for the initiating-coverage skill**

In Task 5 (Report Assembly) of the initiating-coverage skill, which ships in the equity-research plugin of Anthropic's financial-services repository, Claude is told to read `[Company]_Financial_Model_[Date].xlsx` with the XLSX skill and rebuild its data as Word tables. Four of the tabs map to the report as follows.

**Income Statement tab.** The entire tab of 40-50 rows is extracted, with no line item left out: Revenue, COGS, Gross Profit, Operating Expenses, EBITDA, Net Income and the rest. The table keeps both the historical and the projected columns, which the workflow gives as 2020A-2024A and 2025E-2029E.

**Scenarios tab.** This tab yields a comparison table with key metrics down the rows and Bull, Base and Bear across the columns, placed with `chart_14_scenario_comparison.png`. Its data also informs the Scenario Analysis, critical new writing of 1,500-2,000 words. The Bull Case and Bear Case take 500-700 words each, and both give parameters, probability and valuation, with catalysts in the Bull Case and downside triggers in the Bear Case. The Base Case explains the most likely scenario and its rationale in 300-500 words, and the Scenario Comparison takes 200-300.

**DCF tab.** Columns A-C of the first 20 rows hold Assumption, Value and Source, and they become the DCF Key Assumptions table. DCF stands for discounted cash flow.

**Sensitivity Analysis tab.** The full matrix is extracted to show valuation at different parameter combinations, with WACC (weighted average cost of capital) in the rows and terminal growth in the columns. The same DCF Analysis section carries two charts: `chart_28_dcf_sensitivity_heatmap.png`, which is mandatory, and `chart_29_dcf_waterfall.png`.